The WeTransfer plugin for Claude creates every transfer in the user's own WeTransfer account. Two things follow from that. Each transfer shows up in the user's transfer history, and each one is subject to the limits and the expiry of the WeTransfer plan that the user has.